**Q: I keep seeing `xhigh` and `max` in discussions about Claude models. What are these, and should I just pick the biggest one?**

They are two of the levels of the effort parameter, which several Claude models support. Effort trades intelligence for speed and cost, so the level that you pick affects how capable, how fast, and how expensive the model is for your task.

Don't begin by picking the biggest. Begin at your model's recommended effort level, run your evals, and adjust the level according to the results. This is worth trying before you change models, because tuning effort often works better than switching. Confirm that your model supports effort first, since several Claude models do but support is model-specific.